`client.beta.organization.spend_limits.set` is the Python SDK method that sets or raises a per-user override, meaning a spend limit written for one Claude Enterprise member through the Spend Limits API. It takes a `scope` that names the user, an `amount` and a `period`. The `amount` is a decimal string in minor units such as cents. The object that comes back has an `id` and an `amount`.

```python
client = anthropic.Anthropic()

spend_limit = client.beta.organization.spend_limits.set(
    scope={"type": "user", "user_id": "user_01AbCdEfGh"},
    amount="500000",
    period="monthly",
)

print(f"id: {spend_limit.id}")
print(f"amount: {spend_limit.amount}")
```